"Notes on confidentiality" is the last section of the `matter.md` template in the matter-workspace skill of the regulatory-legal plugin, from anthropics/claude-for-legal. For a matter whose confidentiality level is heightened or clean-team, it records why, who may see the matter files, and whether cross-matter context (reading across matter folders) is permissible for that matter even if the setting is globally on.

```markdown
## Notes on confidentiality

[If heightened or clean-team, describe why. Who may see matter files. Whether cross-matter context is permissible even if globally on.]
```